Your environment worker has two memory duties when a Claude Managed Agents session runs in a self-hosted sandbox. Before the agent's tools run, it downloads each attached memory store (a beta collection of text documents that persists across sessions) into the sandbox. Afterward it keeps that copy in sync with the store, since the directory is not a live mount. This arrangement is unavailable on Claude Platform on AWS and on Claude Models on Google Cloud (Anthropic managed), where self-hosted sessions can't use memory stores.